**Is there an API call that tells me which of our groups have their own Claude Code settings?**

Yes. Send `GET /v1/organizations/claude_code/managed_settings/rbac_groups`, the Claude API endpoint called List RBAC Group Claude Code Managed Settings. It returns the RBAC Groups (role-based access control groups) in your organization that have Claude Code managed settings. The results are sorted by precedence, so the group at the top of the list is the one with the highest precedence.

Check your eligibility before building on it. The endpoint belongs to the Claude Code Managed Settings API, which is in beta and is offered only to Claude Enterprise organizations. Each request also has to carry the header `anthropic-beta: ce-claude-code-managed-settings-2026-10-06`.